**Reviewing a teammate's pull request for Claude Managed Agents. They put `system` and `tools` at the top level of `sessions.create()` because this one run needs a special prompt. Approve?**

Ask for a change. In Claude Managed Agents (beta), `model`, `system` and `tools` must not be passed to `sessions.create()` as top-level fields. All three are fields of `agents.create()`, the call that creates the persisted agent config. The session request refers to that config through its `agent` field, for example `agent: "agent_abc123"`.

Your teammate's goal has a supported route. To give a single session a different model, system prompt or tool set, override the agent configuration for that session. If the new prompt turns out to be meant for future runs in general, update the agent itself with `POST /v1/agents/{id}`.